**`local_label_policy_loaded` and testing a label list**

`"event":"local_label_policy_loaded"` marks a line in `mcp-server-office365-builtin.log`, the local Microsoft 365 connector's log in Claude Desktop's logs directory. On that line, `"labelCount"` is the number of sensitivity labels you listed for blocking. The list takes effect at the app's next check of the configuration in Claude Desktop 20.24353.0 or later, and at a restart in earlier versions. For a direct test on one device, ask Claude to read a file with a listed label and a file without one. Only the second should be readable.